**Making the token endpoint the audience in Claude Tag**

An admin who wants the token endpoint itself to be the audience for a Claude Tag authorization server connection enters no issuer at all. In this kind of connection, Claude presents a short-lived identity token to an OAuth 2.0 server the organization runs and receives an access token back. The field to leave blank is **Issuer URL**. An organization that prefers to supply its server's issuer identifier can type it there, provided it uses HTTPS and shares the token endpoint's host.